**Q: We benchmarked a few ways of grouping tools on our MCP server. Does the Progressive Disclosure WG have a dedicated spot for results like that?**

A dedicated spot has been proposed but is not yet underway. The agenda of the Model Context Protocol (MCP) Progressive Disclosure Working Group lists an "Experimental findings repo section," a dedicated section of the repository for implementations and evaluation results. Its status is Proposed and no champion has been named. Meanwhile, experimental findings are one of the purposes of the group's weekly discussion meeting, which anyone may attend, and the group solicits deployment experiences and feedback from users of extensions to prioritize feature development.